**A treasury platform spanning 100+ countries of connections**

Bank and ERP (enterprise resource planning) connections across 100+ countries are the reach claimed for one treasury platform listed in the Claude marketplace. By the listing's account, finance teams get cash management, payments, forecasting, bank reconciliation and investments unified on a single platform, which is billed as AI-native. The platform's name is Atlar, and both the country figure and the description are the listing's own claims.